A biostatistician wants to average cell densities, but each reading in her JSON file is a number bundled with its unit inside braces. She needs the number in a column by itself.

ASM, a hierarchical JSON format, stores such readings in a "value datum pattern", for example `"viable-cell-density": {"value": 2500000, "unit": "(cell/mL)"}`. The `flatten_asm` function in the instrument-data-to-allotrope skill's flattening guide (bio-research plugin, `anthropics/knowledge-work-plugins`) splits them for each measurement `meas`:

```python
for key, value in meas.items():
    if isinstance(value, dict) and "value" in value:
        col = key.replace("-", "_")
        row[col] = value["value"]
        if "unit" in value:
            row[f"{col}_unit"] = value["unit"]
    else:
        row[key.replace("-", "_")] = value
```

Hyphens become underscores, so she gets `viable_cell_density` holding 2500000 and `viable_cell_density_unit` holding `(cell/mL)`. The unit column is written only when a `unit` key exists. Any other field is copied unchanged under its underscore-converted key, so `sample-identifier` becomes `sample_identifier`.